To document where a company's current share price and market cap came from, an earnings preview built with the earnings-preview-beta skill of the S&P Global plugin (anthropics/financial-services repository) lists the exact retrieval call next to each value. Both values are attributed to S&P Capital IQ. Market cap is recorded with this call:

```
get_capitalization_from_identifiers(identifier='[TICKER]', capitalization='market_cap')
```

The current stock price comes from daily price data, requested as follows:

```
get_prices_from_identifiers(identifier='[TICKER]', periodicity='day')
```